**Q: Before I add the Bubble Letter Generator plugin to Claude, I'd like to know what's bundled in it. I assume it talks to some outside service. Is that correct?**

That's correct. The Claude marketplace listing for Bubble Letter Generator names two included items. The first is "Pagespool for FontForge", which connects to `api.pagespool.com`. That address is the outside connection you were asking about. The second is a component named `bubble-letter-generator`, whose description says it is for use when someone wants a name, a list of names, a few words or the alphabet in bubble, balloon, puffy or graffiti letters.